**Comparison: Playwright MCP, Puppeteer MCP and context7 for web projects**

Three MCP (Model Context Protocol) servers in the catalog of the claude-automation-recommender skill, part of the Claude Code Setup plugin, can apply to a web project. Two of them drive a browser and one supplies documentation.

| Server | Best for | Cases that the skill lists |
|---|---|---|
| Playwright MCP | Frontend projects needing browser automation, testing or screenshots | UI component testing in React, Vue or Angular apps; E2E validation of user flows; visual regression testing by screenshot comparison; debugging UI issues; testing multi-step forms |
| Puppeteer MCP | Headless browser automation and web scraping | PDF generation from HTML for reports; data extraction; headless testing in CI environments |
| context7 | Projects using popular libraries or SDKs | React, Vue, Angular; Express, FastAPI, Django; Prisma, Drizzle; Stripe, Twilio, SendGrid; AWS SDK, Google Cloud; LangChain, OpenAI SDK |

Playwright's cases center on the interface that a user sees. The skill's reference says that with Playwright MCP, Claude can interact with the running app, take screenshots, fill forms and verify UI behavior. Puppeteer's cases center on headless work: turning HTML into a PDF, scraping data or running tests in CI.

React, Vue and Angular appear under both Playwright MCP and context7, for different purposes. Under Playwright they signal a need for component testing. Under context7 they are frontend frameworks whose current documentation Claude can fetch live rather than drawing on training data, and the reference credits this with fewer hallucinated APIs and fewer outdated patterns. A Vue app therefore matches both entries, while a project whose job is producing PDF reports from HTML matches the Puppeteer entry.